One server call and one browser redirect start a sign-in when you keep the authorization values out of the browser in the Sign in with Claude beta. First, the back end needs a reference that stands in for the values, which it obtains as `request_uri` by posting them to `https://auth.claude.com/v1/oauth/par`. Second, the browser has to reach the place where the user signs in to Claude and approves the app, so a 302 sends it to `https://auth.claude.com/oauth/authorize` with only `client_id` and `request_uri` attached. This pair of hops is a pushed authorization request. Endpoints can change while the beta lasts.